You activate a profile with `ant profile activate`, or export `ANTHROPIC_PROFILE`, and API requests from the Claude Platform `ant` CLI still go out under some other credential. Check stderr, where `ant` prints a note when an environment credential is being used in place of the profile's. Two variables cause this, since each takes precedence over both the active profile and a profile named by `ANTHROPIC_PROFILE`: they are `ANTHROPIC_API_KEY` and `ANTHROPIC_AUTH_TOKEN`.